**Why do `/plugin errors` and `/plugin stats` both dump me on the Discover tab in Claude Code? And how do I jump to my installed plugins?**

Those two shortcuts depend on what your session supports. `/plugin errors` reaches the **Errors** tab only in sessions where the `/notifications` command is available, and `/plugin stats` reaches the **Stats** tab only where `/skill-doctor` is available. In any other session, each one falls back to opening the plugin panel on **Discover**, which matches what you're seeing.

For installed plugins, type `/plugin manage` in an interactive terminal session, and the panel opens on the **Installed** tab.